**Why does our pattern-matching classifier fail on free-form support emails, and would Claude treat them any differently?**

Traditional ML classifiers often depend on bag-of-words models (which count words and ignore their order) or simple pattern matching. They often struggle with unstructured data and need extensive feature engineering, meaning hand-built input signals, to cope with it.

Claude takes a different route. Its language understanding lets it classify a ticket from content and context instead of relying on strict ontological structures, that is, rigid predefined schemes of concepts. Claude also excels at applying underlying rules when a class is defined by conditions rather than by examples. If your team describes a queue with a rule about what the customer means, that is the kind of semantic definition that suits Claude.